**Which tokens show up in my usage?**

*First time trying programmatic tool calling. My tool sent Claude's script a big JSON payload, yet my token usage hardly moved. Is something being missed?*

Nothing is missing. When Claude's code in the code execution container calls your tool, the result you return does not count toward input or output token usage. Two things do count: the final code execution result and Claude's response. A script that reads a large payload and prints a three-line summary therefore adds only those lines as its result. As for price, programmatic tool calling uses the same pricing as code execution on the Claude API, so the code execution pricing is the place to look for costs.